An employee asks a support agent "What's the status of the pump station job?" and then stares at a spinner for several seconds. The delay covers Claude choosing a tool, writing that tool's input, the app running the tool, and Claude composing a reply. The screen stays uninformative because the app's tool loop gets each Messages API response only after it is finished. This is the behavior of a loop without streaming, such as a Python loop that sends every request with `client.messages.create(...)` and waits for the complete result.